**I run Claude Code headless in a script with the sandbox on. How do I find out which sites got blocked when nobody was there to approve them?**

Look at the `permission_denials` field in the JSON output of `claude -p`. Claude Code 2.1.359 (January 5, 2027) extended that field so that it lists each site the sandbox blocked and that nobody could be asked about, which is the situation you describe. Have your script parse the JSON result and read `permission_denials` to see the blocked sites. Run `claude --version` first to confirm that your machine has this release, since the per-site listing arrived with 2.1.359.